A printing company's filter hunts for a two-line banner that its slow job-estimating tool prints: "INTERNAL" and then "COST SHEET" on the next line. Results delivered late in a conversation pass through unmatched.

The filter runs in an AI security server for Inference hooks, available only to Claude Enterprise organizations. The estimator is an async tool: the application answers the call right away and sends the output after the conversation has moved on. The API can add short text for Claude to the transcript, for example a header in a result and a prefix on each line of late output. A rule that spans lines or depends on the start of a line can miss such output.

Matching inside a line, where possible, avoids the problem:

```python
hit = any("COST SHEET" in line for line in block["content"].split("\n"))
```